# Questions and Answers on Reading Responses from Claude Managed Agents for Amazon Bedrock

These answers apply to the beta Claude Managed Agents API for Amazon Bedrock.

**Why does an agent in a list have no `system`, `tools` or `metadata`?**
A list returns each agent as a `BetaManagedAgentsBedrockAgentListItem`, which leaves those fields out. Retrieving the agent by its `id` gives access to them. For a version other than the current one, the retrieval also needs `version`.

**Can the model's settings be read from a list?**
Only the model ID appears there, in `BetaManagedAgentsBedrockAgentListItemModel`. Any other setting of the model requires retrieving the agent.

**How does multiagent orchestration appear on an agent?**
It appears as `BetaManagedAgentsBedrockMultiagentCoordinator`, the resolved form of the configuration. The coordinator is supplied in requests as `BetaManagedAgentsBedrockMultiagentCoordinatorParams`.

**Does a multiagent roster entry keep the form it was sent in?**
Requests allow three forms for an entry: an agent ID string, a versioned agent reference, or `self`. A resolved entry has one form, `BetaManagedAgentsAgentReference`, which carries a concrete version. Its fields are `type: "agent"`, `id` (a string) and `version` (a number in int32 format).

**How is the caller of a request described?**
`BetaManagedAgentsCallerIdentity` covers four cases. A person is a `BetaManagedAgentsPersonActor`, an AWS IAM (Identity and Access Management) role is a `BetaManagedAgentsRoleActor`, an IAM user is a `BetaManagedAgentsIAMUserActor`, and an AWS account's root user is a `BetaManagedAgentsRootUserActor`.

**What if the caller's `type` is unfamiliar?**
Anthropic's API reference says to treat a `type` that is not recognized as an unknown caller.